**`is drawn twice; each takes its own key` in Claude Code mods**

This message reports a duplicate `key` in the element tree that a Claude Code mod's `ui.render` hook returns for drawing. It names the kind of element and the shared key:

```text
Input "size" is drawn twice; each takes its own key
```

Here two `Input` elements both use `size` as their `key`. Rename one of them so that every element of that kind carries a `key` of its own.